An integration that lists the meeting or webinar summaries of a whole Zoom account will find only suffixed OAuth scopes for the job in the Zoom plugin's granular scopes reference, part of anthropics/knowledge-work-plugins. The two entries are:

```
meeting:read:list_summaries:admin
meeting:read:list_summaries:master
```

A plain version with neither ending does not appear there. Both entries belong to the endpoint called "List an account's meeting or webinar summaries".